Mystery-dinner hosts chat at length with a plot-writing assistant, and the growing conversation is cached. Occasionally `claude-fable-5-1` refuses a turn, the app resends it to a different Claude model, and the developer notices that the whole conversation is billed as a cache write again.

Fallback credit addresses this cost: it lets a refused request be retried on another model without paying to cache the conversation twice. The feature is in beta. The app sends `fallback-credit-2026-07-01` on the first request, takes the credit token from the refusal, and includes it on a matching retry to a permitted fallback model within 5 minutes, using the same betas.

Not every refusal has a token. A `null` token most commonly means that the request read nothing from the cache, and the app then retries without one. When `usage.fallback_credit.status` is `redeemed`, only the part that the first model read from its cache is credited.